**Q: I assumed the initiating-coverage template averages its valuation methods equally to reach a price target. Does it?**

It doesn't; the weights are unequal. The report template of the initiating-coverage skill in Anthropic's anthropics/financial-services repository assigns pages 32-34 to Valuation Analysis, and those pages open with a methodology summary table. That table weights discounted cash flow (DCF) analysis at 50%, trading comparables at 30% and precedent transactions at 20%. Each method's row shows an implied value range, written as $XX - $YY, and a weighted value. The bottom row combines the three methods into a weighted average price target.